**I parse the Claude Code wire protocol myself. If the initialize response has no `pending_permission_requests`, I can assume nothing is waiting for approval, right?**

No. A missing field points to an older CLI and proves nothing about pending requests. On Claude Code v2.1.268 or later, the wrapper of every successful `initialize` response includes the `pending_permission_requests` array, and a process with no unresolved permission request sends it empty. Versions before v2.1.268 could leave the field out.

So an empty array is the signal that this process has nothing unresolved, while an absent field tells you that you're talking to an earlier version. Applications that use the TypeScript Agent SDK's `canUseTool` callback have the array read for them by the SDK.